When an application built on the Claude API passes data to an outside website, tool, or integration, that service's own data handling practices need to be reviewed, one service at a time. A comparable no-retention offering may exist there, but Anthropic's arrangement does not reach it. Content that has been flagged, and data under a legal hold, are outside the arrangement as well. These are limits of legacy zero data retention, known as Legacy ZDR.